**Seeing who a member has shared a Plugin with**

A member who owns a Plugin on the Claude platform can share it with a single member, with an RBAC Group, or with everyone in the organization. To see the grants that owner has made, starting from the latest, call `GET /v1/organizations/plugins/{plugin_id}/shares`. The beta organization Plugins API refers to this read operation as List Plugin Shares.